Every morning Tomás, who maintains an open-source library, glanced at a small counter in Claude Desktop to see how many automated runs he had left for the day, and he rationed his jobs around it. One day in June 2026 the counter was gone, and he suspected a bug.

The removal was deliberate. Claude Desktop v1.14271.0, released on 2026-06-18, changed how routines in Code are counted. Before that release, routines drew on a separate daily included-run limit. From v1.14271.0 they counted against the user's regular usage limits instead, and the included-runs indicator was removed along with the separate limit.

For Tomás, the number to plan around became his regular usage limits: each routine run counts against them, and there is no separate daily allowance of runs to track.